A release engineer named Tomasz has a Claude Code mod with a `tool.call` hook that checks Claude's actions. After an odd error, he needs to know one thing: did the command actually run? The line Claude Code wrote answers it. Both possible lines mean Claude Code couldn't copy a value to or from a hook that checks an action, but they differ in outcome. `call refused` means Claude Code refused the action in the hook's place. `result withheld` means the tool's work stays done, and Claude reads a note where the result would have been. Tomasz looks in the transcript if his interactive session was started with `--plugin-dir`; for a mod installed from a marketplace, he looks in the debug log, which `claude --debug` produces.